`KJUR.jws.JWS.sign`, from the `jsrsasign` package, is the function that the Zoom plugin's Fast Mode Node Example uses to create the JSON Web Token (JWT) it presents to Zoom Scribe. The signing algorithm is HS256. In the payload, the `iss` claim is set to the `ZOOM_API_KEY` environment variable, alongside the timestamps `iat` and `exp`, and the last argument, `ZOOM_API_SECRET`, is the secret that signs the token.

```js
return KJUR.jws.JWS.sign(
  'HS256',
  JSON.stringify({ alg: 'HS256', typ: 'JWT' }),
  JSON.stringify({ iss: process.env.ZOOM_API_KEY, iat, exp }),
  process.env.ZOOM_API_SECRET,
);
```